**How does a vault tell which of my credentials goes with which service?**

*My Claude Managed Agents vault will hold an OAuth token for Notion's MCP server plus a plain API key for a CLI. Is the lookup done by display name?*

The key depends on the kind of credential, and in neither case is it the display name. MCP credentials are keyed by the MCP server's URL, held in `mcp_server_url`, so the token is injected when the agent connects to a server at that address. Environment-variable credentials are keyed by `secret_name`, the name of the variable. The relevant `auth` fields look like this:

```json
{ "type": "mcp_oauth", "mcp_server_url": "https://mcp.notion.com/mcp" }
```

```json
{ "type": "environment_variable", "secret_name": "NOTION_API_KEY" }
```

If no MCP credential matches a server's URL, the connection is attempted unauthenticated.